**What Claude redoes after a failed final check**

If a filled PDF does not pass its check, the work resumes at creating the field mapping. Incomplete citations in a research summary send the work back to cross-referencing claims. Anthropic's example Agent Skill workflows state these routes in plain words: "If verification fails, return to Step 2" for the form and "If citations are incomplete, return to Step 3" for the research task. An author gets the same looping behavior by closing the numbered procedure in the Skill's `SKILL.md` instruction file with a verification step that names an earlier step.